The `earnings-preview-single` skill in the S&P Global plugin (Anthropic's anthropics/financial-services repository) pulls 8 quarters of segment data, not 4. Its reason is that year-over-year (y/y) comparisons need the year-ago quarter: calculating y/y for Q3 2025 requires Q3 2024, which the skill calls the 5th quarter back. If the prior-year quarter's segment data is not available in the API response, Claude is told not to estimate or fabricate it and to state "y/y not available" in the report.